**`/.well-known/openid-configuration` and the other setup inputs**

`/.well-known/openid-configuration` and `/.well-known/oauth-authorization-server` are the paths where an OAuth authorization server usually serves its metadata. That metadata is one of three things to have ready before configuring OAuth sign-in through an MCP tunnel in Claude Enterprise. The second is a running tunnel, deployed with Helm or Docker Compose, whose configuration you can edit and which already has a route to the MCP server. The third is a person: an Owner or Primary Owner has to add the MCP server's connector.